**Franklin Templeton Funds and Insights: scope and limits**

Franklin Templeton Funds and Insights is a plugin listed in the Claude marketplace. It gives users a way to explore three kinds of public material from Franklin Templeton: information about its funds, links to fund documents, and the investment insights that the firm has published. The listing names three things that a user can do with it: ask about a fund or product, find the documents that are available, and search recent investment research.

The listing also calls the plugin a connector. Its work is done through two tools:

- `get_ft_query_funds`
- `get_ft_search_insights`

Both tools are read-only, which means that they retrieve information and do not change anything.

The boundaries that the listing sets are consistent with this design. The connector does not access client accounts, holdings or transactions, so a user's own positions with Franklin Templeton are outside its reach. It also does not execute trades. A person can use it to read about a fund and locate that fund's documents, but cannot use it to buy or sell the fund.

One further limit concerns how the output should be read. The listing states: "Content is informational and is not personalized investment advice." What the connector returns is public and published material, and it is not a recommendation tailored to the person who asked.